**Our pipeline already submits everything as batch jobs. Can a cache preload be the first item in the batch?**

A cache pre-warm can't go there. Pre-warming means sending a request with `max_tokens: 0` so that Claude's prompt cache is written without any output being generated, and the Claude API rejects `max_tokens: 0` inside a Message Batches request.

Two reasons explain the rule. Pre-warming is meant to lower time-to-first-token, the delay before a response begins, and that measure does not apply to batch processing. A cache entry written during batch processing would also likely expire before the follow-up request runs. If you have latency-sensitive traffic as well, pre-warm it with a regular Messages API request sent outside the batch.